**Is there a pattern to the stream event names, or do I memorize them?**

*New to the Claude API. I keep mixing up the streaming events and would love a mnemonic.*

Think two scopes times three stages, which gives six event types. The prefix names the scope: `message_` events describe the whole message, and `content_block_` events describe an individual block, meaning one piece of the reply such as text or a tool call. The suffix names the stage.

| Stage | Whole message | Single block |
| --- | --- | --- |
| start | `message_start` | `content_block_start` |
| delta | `message_delta` | `content_block_delta` |
| stop | `message_stop` | `content_block_stop` |

The two deltas carry different things. `content_block_delta` holds incremental content for each token or chunk, while `message_delta` holds `stop_reason` and usage.